After many turns, a Claude API agent's transcript tends to carry old tool results and completed thinking that no longer serve the task. A developer may want that material gone without having the conversation summarized. Clearing those tool results and thinking blocks, based on thresholds that can be configured, produces a leaner transcript. This pruning is the job of context editing.